**AWS shop here. What are the catches for Resumable Messages?**

*Short version, please.*

There are two. First, Resumable Messages isn't available in AWS GovCloud, and that holds for both Amazon Bedrock and Amazon Bedrock (bedrock-runtime). Second, on bedrock-runtime it works through InvokeModel only, so calls made through Converse can't use it.

The feature is in beta on each platform that offers it:

- Claude API
- Amazon Bedrock
- Amazon Bedrock (bedrock-runtime)
- Claude Platform on AWS
- Claude Models on Google Cloud (Anthropic managed)
- Claude Models on Google Cloud (Google managed)
- Microsoft Foundry

The GovCloud and Converse limits are attached to the Bedrock options as described above.